Midway through the afternoon, a mobile developer's turns in Claude Desktop begin to fail. He is connected over SSH to a Mac build machine, where Claude Code reaches Amazon Bedrock with the machine's AWS profile. That profile uses single sign-on, and he last signed in a while ago.

An expired sign-in produces exactly this symptom. In an SSH remote session that uses the host's profile, Claude Desktop can't sign in on the host or renew the sign-in, so turns fail until the user signs in there again.

He opens a terminal on the host and signs in to AWS. Single sign-on needs version 2 of the AWS CLI on the host. Using the host's profile requires Claude Desktop 7.37095.0 or later and a Linux or macOS host.